**We auto-delete idle sessions in Claude Desktop for the whole company, but a few people want to keep their history. How do I exempt them?**

Give those people a configuration in which all three retention periods are set to 3650 days, the top of the allowed range of 1 to 3,650. The three managed-configuration keys are:

- `chatSessionRetentionDays`, which deletes chats with their files
- `taskSessionRetentionDays`, which deletes tasks with their uploads and outputs (named `coworkSessionRetentionDays` before version 19.28495.0)
- `codeSessionRetentionDays`, which deletes Code sessions and conversations

All three apply only in Claude Desktop's third-party mode. Pinning chats or tasks is no substitute, because pinned sessions are deleted too. Separately, `cleanupPeriodDays` in Claude Code's managed settings, or a value under 2 in a user's own settings, can delete Code conversations sooner.